**Wait it out, or edit the issuer?**

Signature errors begin on Claude Platform token exchanges moments after your identity provider switched signing keys. Whether waiting helps depends on how the Workload Identity Federation issuer obtains its public keys (its JWKS). If Anthropic fetches them over the network, the failures might last as long as 1 minute, the time its cache can take to refresh. That applies to the `discovery` and `explicit_url` modes. If you supplied the keys yourself at registration, waiting fixes nothing: all exchanges fail until the new JWKS is in the issuer configuration. That mode is `inline`.